Idle cleanup is already switched off in the settings at a genealogy research service, as the restore preparations require, and the developer has ticked that box. What she hasn't checked is her own terminal, where she exported some deployment variables last month.

In a Docker Compose restore of self-hosted Claude Managed Agents, a value of `CMA_SANDBOX_WORKSPACE_KEEP` set in the terminal can turn idle cleanup back on. The first step toward leaving only the database running is therefore to remove it, ahead of shutting down the stack:

```bash
unset CMA_SANDBOX_WORKSPACE_KEEP
docker compose down
```

She runs `docker compose down` in the Compose directory where the stack was last started, and keeps using this terminal for the remaining `docker compose` commands of the restore.